**Q: Made an artifact in Claude Cowork back in July 2026. Still runs fine, but I can't change it directly. Is it broken?**

It isn't broken. Artifacts made in Claude Cowork before August 19, 2026 are called live artifacts, and yours falls in that group. Live artifacts keep working, but you can't edit them in place, which matches what you're seeing.

Don't confuse them with legacy artifacts, a separate category with its own cutoff: those are artifacts made in a chat before September 16, 2026. The Help Center article "Use live artifacts in Claude Cowork" has more about the Cowork kind.